Tobias teaches secondary school chemistry and uses Claude on a personal Pro plan. A colleague showed him how Claude follows her saved method for building lab worksheets, and told him to switch on a setting about running code first. He can't find any setting with the name she gave.

What she showed him is a skill, which gives Claude specialized knowledge or a workflow, and skills require code execution. On an individual Free, Pro, Max, or Ultra plan, the setting is under Settings > Capabilities and is named "Code execution and file creation." In the updated Settings layout, the same setting is called "Create and edit files," so Tobias should look for either label and make sure it is enabled. He then goes to Customize > Skills, where he can enable example skills and upload his own.